Whose prices apply when a second model rescues a refused request? On the Claude API, the rescuing model's own rates do, and the developer has no cache repricing to handle because the API does it automatically. The earlier attempt still counts if it was declined mid-stream: normal rates apply to it. These rules govern server-side refusal fallbacks, the opt-in beta feature for Claude Fable 5.2 (`claude-fable-5-2`) that re-runs a declined request within the same call and is switched on by the `fallbacks` parameter. For declines that come before any output, consult Anthropic's "How refusals are billed" documentation.